A bookkeeper for a family-run construction business types most entries by hand and trusts her accounting software to stop any mistakes. Then an expense turns up in the wrong account, one digit off from the right one.

Anthropic's finance plugin, in its journal-entry-prep skill, describes three errors she should watch for. An unbalanced entry is one where debits do not equal credits; the system should prevent this, but the skill says to check manual entries anyway. A wrong-sign error is a debit entered as a credit, or the reverse. A wrong-account error is an entry posted to an incorrect general ledger (GL) account, and the skill singles out similar account codes as the particular risk. Her one-digit slip is the third kind, and all three belong on the skill's list of 12 common errors.